`user.interrupt` affects an active outcome differently depending on the budget state of a Claude Managed Agents (beta) session. An outcome is the rubric-graded iterate loop started with `user.define_outcome`. Normally the interrupt marks `span.outcome_evaluation_end.result: "interrupted"`. While the session is paused at its budget, the interrupt is accepted but ignored: it is never persisted, nothing changes, and the outcome receives no interrupted mark.